**Design note: refusals in a Rust service on the Claude API**

*Context.* The service calls `claude-opus-5-6` through the `anthropic` Rust SDK, which is in beta. This SDK has no refusal fallback middleware, so a refusal is either detected in our code or handled by the API's server-side fallbacks.

*Detecting a refusal.* A response exposes `message.stop_reason` as an `Option`. With `anthropic::types::messages::StopReason`, the value `Some(StopReason::Refusal)` identifies a refusal, and we log `message.stop_details` for it. A different value, `Some(StopReason::MaxTokens)`, is no refusal: the reply was cut off, and `max_tokens` should go up.

*Decision.* Use server-side fallbacks, a beta feature. On a platform that lacks it, we retry on the fallback model ourselves.

```rust
use anthropic::types::beta::messages::{BetaFallbacksParam, BetaMessageParam, MessageCreateParams};

let params = MessageCreateParams::new("claude-opus-5-6", [BetaMessageParam::user("Hello")], 16000)
    .add_beta("server-side-fallback-2026-07-01")
    .fallbacks(BetaFallbacksParam::Default);
let message = client.beta().messages().create(params).await?;
```

The `client` is built once with `Client::from_env()`.

*Consequences.*

- Requests move to `client.beta().messages()`, whose types come from `anthropic::types::beta::messages`. Although most names there begin with `Beta`, `MessageCreateParams` keeps its plain name, so the import path has to change away from `types::messages`.
- The `add_beta()` call is required alongside `.fallbacks()`, because filling in a beta field never adds its header.
- Responses may include a `fallback` block, recognized by `block.kind() == "fallback"`. Thinking and tool calls that precede it belong to the model that refused. We delete them from `message.content` first, and only then call `tool_uses()` or continue the conversation with `add_message()`. The `fallback` block stays.